To have Claude Code's sandbox on Linux or WSL2 send the real `gh` credential to `api.github.com` while commands see only a placeholder, and to hide the PostgreSQL password file entirely, a user settings file can contain:

```json
{"sandbox": {"credentials": {"files": [{"path": "~/.pgpass", "mode": "deny"}, {"path": "~/.config/gh/hosts.yml", "mode": "mask", "injectHosts": ["api.github.com"]}]}, "network": {"tlsTerminate": {}, "allowedDomains": ["api.github.com"]}}}
```

The `network` block is needed because the sandbox proxy is the only place where the swap occurs. A plain-HTTP test network can use `allowPlaintextInject`; otherwise, masked entries in `sandbox.credentials.files` depend on `sandbox.network.tlsTerminate`.